**We exported chats through the Claude Compliance API in November 2026 and some generated files never arrived. We didn't log the failing IDs. How do we recover them, and must our code change?**

Export those chats again and download the files you're missing. Until December 11, 2026, a bug made the generated-file download and metadata endpoints reject IDs starting with `claude_file_`, returning a 400 `Invalid claude_gen_file_id format` error, so exports could miss files. A release note dated December 28, 2026 announced that these endpoints accept every ID in a chat message's `generated_files` array. Anyone who kept the rejected IDs can simply retry them. An integration that sends these IDs to the file endpoints needs no change.